**Saving a refreshed Slack token pair (Managed Agents vaults, Ruby)**

A token refresh has left you with `xoxp-new-...`, `xoxe-1-new-...` and an expiry of `2026-05-15T00:00:00Z`. The vault, which is the MCP credential store of Claude Managed Agents (beta), should now carry these values. The rotation call in Ruby is `client.beta.vaults.credentials.update`. Watch the two IDs: `credential.id` leads as a positional argument and the vault follows as `vault_id:`, whereas `credentials.create` starts with a positional vault ID.

```ruby
new_auth = {
  type: "mcp_oauth",
  access_token: "xoxp-new-...",
  expires_at: "2026-05-15T00:00:00Z",
  refresh: {refresh_token: "xoxe-1-new-..."}
}
client.beta.vaults.credentials.update(credential.id, vault_id: vault.id, auth: new_auth)
```